# Pre-launch checklist for domain lists in Claude Managed Agents

Run through these checks before shipping an agent whose `web_search` or `web_fetch` entry carries `allowed_domains` (the only hosts the tool can reach) or `blocked_domains` (hosts it can never reach). Managed Agents is in beta and uses the header `managed-agents-2026-04-01`. The field names match domain filtering on the Messages API server tools, but a list copied from there still needs review.

**Each list on its own**

- [ ] The list holds no more than 64 domains, which is the Managed Agents cap.
- [ ] No `web_fetch` domain includes a path. An entry such as `example.com/*` becomes `example.com`.
- [ ] Every entry is ASCII, with internationalized names in `xn--` form. The Messages API accepts Unicode entries while advising against them; Managed Agents does not accept them.

**Lists acting together in a multiagent session**

- [ ] For each agent in the `predefined_agents` list of `subagents`, you have gathered all the lists that bind it: its own, those of any agent that called it, and the current lists of the agent the session runs. All are enforced at once.
- [ ] Every host the agent needs is covered by every applicable `allowed_domains` list. One list that omits the host makes it unreachable.
- [ ] No needed host is matched by any applicable `blocked_domains` list, because those lists add together.

As a spot check, take a session agent that blocks `example.org` and a listed agent that blocks `example.net`. The listed agent's tool can reach neither site.